**The `mcp__` full name of a Claude Code mod tool**

`mcp__my-mod__ticket` is the name under which Claude sees a tool called `ticket` that the plugin `my-mod` registered through a Claude Code mod. Every such full name joins four parts: `mcp__`, the plugin's name, two underscores, and the name given to `$.tool.register`. The mod handles Claude's calls in a `tool.call` hook whose matcher filters on this full name. In JavaScript:

```javascript
on('tool.call', { tool: 'mcp__my-mod__ticket' }, async ($, e) => {
  const response = await $.http.fetch('https://tickets.example.com/api/' + encodeURIComponent(e.id))
  return { result: response.ok ? response.text : 'Lookup failed with status ' + response.status }
})
```